Claude refuses an OAuth sign-in through an MCP tunnel in Claude Enterprise when the post-sign-in redirect carries an RFC 9207 `iss` value that differs from the newly published `issuer`. Two more preparations go with that issuer change: reviewing other applications that validate `issuer`, and letting the MCP server accept both old and new values if tokens contain it. All three apply because `issuer` becomes the route's tunnel hostname, such as `https://auth.abc123.tunnel.anthropic.com`, when you publish split metadata.